**Validating `gateway.yaml` in CI**

*Can I check a Claude apps gateway config in CI without standing up Postgres?*

Yes. Run the gateway command with `--check config`, which checks the config file and its managed policies and needs no database. It requires Claude Code v2.1.334 or later:

```bash
claude gateway --config gateway.yaml --check config
```

The CI job still has to supply whatever the file references. Set each environment variable that appears as `${VAR}`, and provide each file that appears as `${file:/path}`. Those are the two forms `gateway.yaml` uses to pull in secrets. The same command works as a manual check before you deploy a policy change.